**The `actor` dimension ranked by request count (Python)**

`actor` is the dimension that says who a request is attributed to, such as a user, a service account, or an API key. Grouping on it and setting `order_by="requests"` in Claude Platform's Usage and Cost Analytics API (beta) puts the busiest identities first. This Python SDK example covers September 2026:

```python
client = anthropic.Anthropic()

rows = client.beta.organization.analytics.usage.list(
    starting_at="2026-09-01T00:00:00Z",
    ending_at="2026-10-01T00:00:00Z",
    group_by=["actor"],
    order_by="requests",
    limit=25,
)

for row in rows:
    print(f"{row.group.actor}: {row.usage.requests}")
```

`limit=25` sets only the page size, because the SDK fetches the remaining pages during iteration.